# Decision Guide: Which Federation Activity Type Answers Your Question?

The Claude API endpoint GET `/v1/compliance/activities` can be filtered with `activity_types[]`, which cannot be combined with `exclude_activity_types[]`. For OIDC federation, an issuer is a registered external identity provider and a rule decides what that issuer's tokens may authenticate as. Choose the activity type by the question you have.

**Which rules were created?** Use `platform_federation_rule_created`. It records a new rule that lets an issuer's tokens authenticate as a service account, a user or an OAuth app.

**What claims or condition did a rule match on at creation?** The creation activity cannot answer this. A rule may match on token claims or a condition expression, but that event leaves them out.

**Was a rule turned on for a particular workspace?** Use `platform_federation_rule_workspace_added`. It pairs `federation_rule_id` with `workspace_id`, the workspace the rule was enabled for.

**Was a rule turned off for a workspace?** Use `platform_federation_rule_workspace_removed`, which records a rule being disabled for a workspace.

**Was the rule itself archived?** Use `platform_federation_rule_archived`. Its `federation_rule_id` is the tagged ID of the archived rule. This is a different activity from disabling a rule for a workspace.

**Did an issuer's settings change?** Use `platform_federation_issuer_updated`, which carries `federation_issuer_id` and may carry an `updates` array. Every entry gives the changed field in `type`, with `previous_value` and `current_value` beside it. For key-related questions, look for `jwks_source`, `jwks_url`, `jwks_keys_sha256`, `jwks_polling_disabled_at` or `discovery_base`. The other possible values of `type` are `issuer_url`, `ca_cert_pem_sha256`, `check_jti`, `max_jwt_lifetime_seconds`, `name` and `unspecified`.